**Whole-request token comparison for a Claude Sonnet 5.6 migration**

A token usage comparison on a few whole requests belongs in any move to Claude Sonnet 5.6. The reason is that the API can add a different number of tokens for the system prompt and tools than it did on the previous model. Sharing a tokenizer (the component that turns text into tokens) doesn't remove the need: Claude Sonnet 5.5, Claude Sonnet 5 and Claude Haiku 5.5 all use the same one as Claude Sonnet 5.6, and their totals can still differ.